Adding a runnable example to the Anthropic SDK for Python takes three steps. The contributor writes a Python file with the shebang (interpreter line) `#!/usr/bin/env -S uv run python`, marks it executable, and runs it directly against the API.

```sh
$ chmod +x examples/<your-example>.py
# run the example against your api
$ ./examples/<your-example>.py
```

As the paths show, the file belongs in the `examples/` directory of anthropic-sdk-python, where contributors are free to edit existing files and add new ones.